A one-line request such as "Build a DCF model for Costco in .xlsx" is sufficient raw material for first grading criteria. In Claude Managed Agents (beta), an outcome is a task whose artifact a grader scores against a rubric, and it should not be skipped because no rubric was handed over. From the description alone, write between 5 and 10 concrete criteria that cover format, required content and the quality floor, then flag them for later tuning. Such a draft is called a starter rubric.